`cursor_position` is the member tool of Claude's computer use toolset (`computer_toolset_20260801`) that reports where the cursor is. It takes no parameters, so its input is empty:

```json
{
  "type": "tool_use",
  "id": "toolu_01Ekh3vqB6yTs2mNc4Rw8pLd",
  "name": "cursor_position",
  "toolset_name": "computer",
  "input": {}
}
```

Your application answers the call with a short text result that gives the position in screenshot pixels, for example `X=512, Y=384`.